A parser for the legacy Claude Enterprise token usage report has five keys to handle at the top level of the response. The time buckets sit in `data`, the data watermark in `data_refreshed_at`, paging state in `has_more` and `next_page`, and the Organization's ID in `organization_id`. On the request side, sending `anthropic-version` as a header is optional. This shape belongs to the Claude API endpoint `GET /v1/organizations/analytics/usage_report` (Get Token Usage Over Time), which needs a Claude Enterprise plan and a `read:analytics` key, and which the Usage and Cost Analytics API replaces for new work.